Customers of a literature-survey service get a "your report is ready" email when its agent, built on Claude Managed Agents, stops working. One customer followed the link and found nothing there. The backend had sent the email simply because the session was no longer active.

An idle session doesn't always mean finished work. In Managed Agents, a refusal (a request declined by a safety classifier, a check that runs on requests and responses) ends the agent's turn, and the session goes idle.

The idle event is where the backend can tell the difference. Two fields matter: `stop_reason` and `stop_details`. Treat the turn as refused when either of them has the type `refusal`, which means checking both rather than just one.

With that test placed ahead of the email step, refused turns can trigger a different notice, and the "ready" message no longer goes out for them.